The 2026 State of AI Agents Report asked what measurable outcomes organizations expected from AI agents over the next 12 months. Increased efficiency or faster task completion was the top answer, at 44% of respondents. Next came higher quality or accuracy of outputs (37%), improved customer satisfaction or experience (35%), improved employee productivity or capacity (34%) and cost savings or reduced operating expenses (32%).